**My merge queue commit shows a neutral Claude Approvals check titled "(observe mode)…". Neutral means GitHub will hold it, right?**

No, GitHub counts a neutral check as passing, so that result doesn't hold the entry back. The title tells you the pull request's most recent Claude Approvals evaluation ran in observe mode, the mode in which the policy isn't enforced. Approvals doesn't evaluate the commits a merge queue creates. For a pull request last evaluated in observe mode, the check on the queue's commit normally ends neutral, and its title begins with **(observe mode)**. Other queue commits are normally marked as passed with the title **Stamped for merge queue**.

If you have since started enforcing the policy, rerun the check on each open pull request before queuing it.